# Test plan: failure cases for a Python Claude Tag API client

These cases cover a Python client for the Claude Tag API (beta header `experimental-claude-tag-2026-10-21`, Claude Enterprise organizations only). The client edits channel settings and Claude Tag Bundles, which hold repositories, plugins, credentials and domain entries. Each test simulates a response and checks the client's next action.

| Simulated response | Expected behavior |
| --- | --- |
| `503` on a repositories change | Read the list before anything else, because part or all of the change might be stored. |
| `503` on a plugins change, and the read shows the change | Send nothing more. |
| `503` on either list, and the change is still needed | Retry with exponential backoff, and stop at a limit, since some causes last. |
| `400` with `environment_archived` | Report that `settings.environment_id` must name an active environment. |
| A code that isn't documented | Act on the HTTP status. |

**Splitting a large plugin addition.** After a `503` on a request that added many plugins, the client sends several requests. Every request replaces the Bundle's plugin list, so each must hold the current list plus a few more entries. This local helper builds those lists:

```python
def growing_lists(current, new, step):
    result = list(current)
    for i in range(0, len(new), step):
        result = result + new[i:i + step]
        yield result

assert list(growing_lists(["a"], ["b", "c", "d"], 2)) == [
    ["a", "b", "c"],
    ["a", "b", "c", "d"],
]
```

The letters stand in for plugin IDs.

**Writing message fixtures.** Braces in a documented message mark a part that varies, as in `settings.{setting}: {reason}`, so a fixture fills them in. Where a message says "place", it means a channel or a workspace.